Airtree planned an internal hackathon in which its team pitches Claude Cowork workflows to build. Jackie Vullinghs, Partner at the venture capital firm, mentioned it when Anthropic asked where she saw the most untapped potential for Cowork at Airtree. Her answer began, "We are just scratching the surface," and she went on to list several ideas raised so far.